**Q: Why does the Claude Code iMessage plugin ignore regular SMS texts? Can I turn them on?**

You can, but SMS is off on purpose. The environment variable `IMESSAGE_ALLOW_SMS` defaults to `false`; enabling it makes the iMessage plugin accept inbound SMS and RCS in addition to iMessage. The default exists because SMS sender IDs are spoofable. Messages you send to yourself bypass the plugin's access control, so with SMS accepted, a forged SMS that appears to come from your own number would get past the gate too. The plugin's README says to enable the variable only if you understand the risk.